**Q: Setting up the claude-quickstarts Slack bridge locally. I don't need to paste the agent and environment IDs into `.env`, do I?**

Right, you don't. After `ant auth login` (or exporting `ANTHROPIC_API_KEY`), running `ant apply agents environments` creates the Managed Agents agent and environment and writes their IDs to `claude-lock.json`, which the bridge reads at startup.

```bash
ngrok http 3000
ant auth login
ant apply agents environments
cp .env.example .env
```

The `.env` file is for the Slack secrets. You can optionally set the public URL from `ngrok http 3000` as `BASE_URL` in `.env`, and the startup log will then print the two full webhook URLs.